**Building one plugin that works in chat, Cowork, and Claude Code**

An author who wants a single Claude plugin to serve people in several apps has to plan around the most limited of those apps, because each one uses a different subset of what a plugin folder can carry. Two component types reach chat, Cowork, and Claude Code alike: skills and commands. Expect one difference in chat. There, a command file is treated as a skill, and Claude applies it when the task calls for it.